A cardiologist consulting on a new drug study wants the protocol to say which heart findings will be counted and reported. The clinical-trial-protocol skill in Anthropic's life-sciences repository covers ECG and cardiac assessments in its safety analyses, and it includes them only where they apply to the study. Two measures are named: the QTc interval, the corrected QT interval on the electrocardiogram, and LVEF, the left ventricular ejection fraction. For both, the plan reports the mean, the standard deviation (SD) and the change from baseline. Each also has frequency counts. For QTc, the plan counts values >480 ms or an increase >60 ms. For LVEF, it counts a decline >10% or a value <50%. The cardiologist can check the draft against those four cut-offs.